**One of our older channels stopped getting real answers when we mention Claude. Can I switch it back to Legacy?**

No. In the Claude Tag version setting, **Legacy (disabled)** can't be selected, and it may be the cause of your problem: where a scope is still set to Legacy, mentioning Claude in a channel produces a notice or no reply at all instead of an answer. The version setting lets you choose **New** for a scope, or **Inherit** if the scope is a workspace or a channel. Open `claude.ai/admin-settings/claude-tag`, go to the channel's page on the **Channels** tab under **Claude's access**, check the version, and move it off Legacy. You may need the Owner role or, on Enterprise, the **Claude Tag Admin** permission.